**Can an existing bucket's name go into the EFS dialog?**

No. A bucket that you already own can't lend its name to customer-owned storage for Enterprise Frontier Safeguards (beta), because the Claude Console asks about a bucket that you're going to create. After you choose **Amazon S3** as the provider and click **Continue**, you supply the AWS account ID and AWS region for that bucket. The name you plan to give it goes in the **New bucket name** field of the **Connect storage** dialog.